**A deny rule can go quiet after an issuer switches to HTTPS**

A deny rule that matches an identity provider's old HTTP address stops applying, with no warning, once that provider moves to HTTPS. This affects services around self-hosted Claude Managed Agents during an upgrade from 0.17.0 or earlier. To prevent it, add the HTTPS URL wherever a rule matches the issuer's URL. Such rules can sit in your own authorization service (grants included), on the agent token claim `actor_iss`, on headers populated by `from: creator_issuer`, and on the `principal.issuer` value in short-lived token callback requests.